**TODO(workshop-7) and an unresponsive head of research**

`TODO(workshop-7)`, in `src/lib/orchestrator.ts`, is the stub of Anthropic's Research Desk workshop (Claude Managed Agents) that answers the `dispatch_analysts` tool call. The orchestrator, a long-lived watcher inside the app's server, is what responds to tool calls from the head of research agent. If the head never responds after dispatching, two things need checking: that this stub is implemented, and that the dev server stayed up. Restarting the server re-checks for unanswered dispatches.